**Q: I like the memory tools on my Bedrock agent, but I want deletion switched off and a different permission policy on writes. How do I single those out in `anthropic_beta_bedrock_agent`?**

A: Add entries to `tools.memory_toolset_20261030.configs`. In the Anthropic Terraform provider's resource for a Managed Agents agent on Amazon Bedrock, each entry names one memory tool and can set two optional attributes. The Boolean `enabled` determines whether the tool is enabled and available to Claude, and `permission_policy` is the permission policy for that tool. Either one overrides the memory toolset's `default_config`, the defaults for all tools in the set.

```terraform
memory_toolset_20261030 = {
  configs = [
    { name = "memory_delete", enabled = false },
    { name = "memory_write", permission_policy = { always_ask = {} } },
  ]
}
```